Now and then a reply in Asha's terminal stopped mid-sentence and simply hung. The game developer learned to cancel and resend by hand, and once lost an hour because she had stepped away and nothing had moved.

Claude Code's streaming idle watchdog handles such stalls. It aborts and retries when a response stream produces no events for 5 minutes. Version 2.1.196 (June 29, 2026) turned it on by default for all providers, so on that release Asha had nothing to enable, whichever provider served her requests.

The watchdog acts only after the full 5 minutes of silence, so a shorter pause does not trigger it. Someone who does not want silent streams aborted can disable it with an environment variable:

```bash
CLAUDE_ENABLE_STREAM_WATCHDOG=0 claude
```